A quality lead at a translation agency wants to review the grading criteria behind each Claude Managed Agents deployment, but she does not know whether they were typed in directly or kept as a separate file. Both are possible. In the Anthropic Terraform provider's `anthropic_beta_deployments` data source, `items.initial_events.user_define_outcome.rubric` says how to grade the outcome, and it is either a file reference or text.

For a file reference, she reads `rubric.file.file_id`, the ID of the rubric file. For text, she reads `rubric.text.content`, which holds the rubric content itself. The rubric belongs to the `user_define_outcome` event in `initial_events`, the list of events sent to each session immediately after creation. Since a deployment may use either form, her review has to look at both `file` and `text`. Both are read-only.